**Q: My agents run on Claude Managed Agents. Do I have to do this preserved-thinking migration everyone mentions?**

No. Preserved thinking is the Claude API check that ties each `thinking` block to the conversation that produced it, so editing earlier turns invalidates later reasoning. It matters when your own code builds and resends the history. If Claude Code, claude.ai or Claude Managed Agents manages the conversation history, you have nothing to migrate. The Claude Agent SDK is also exempt, with one condition: it must be managing the history, and the system prompt you give it must stay the same. If your code changes the system prompt it passes to the Agent SDK, that exemption no longer covers you.